Priya, a paralegal at a furniture retailer, opens the files of a plugin her team has started using. She keeps finding words with two tildes in front of them where she expected product names, and she wonders whether something was left unfinished.

Nothing is missing. In the Legal Productivity Plugin, in Anthropic's knowledge-work-plugins GitHub repository, the form `~~category` is a placeholder for whatever tool the user connects in that category. Where Priya reads `~~cloud storage`, the file might mean Box, Egnyte, or any other storage provider with an MCP server. The plugin's files are written this way because they describe workflows by category of tool and not by specific product. To read one, Priya takes the words after the tildes as the category and substitutes the tool she has connected for it.